The founder of a small staffing firm sends out similar agreements again and again, and he would prefer to begin from the firm's standard paperwork than from a blank page. He checks whether a Claude plugin has tools for that.

LinkSquares, a contract lifecycle management plugin on the Claude marketplace, names creating agreements as one of its functions. Its tool list includes two agreement tools, `create_agreement` and `download_agreement`. It also includes two tools named for contract templates, `list_contract_templates` and `start_contract_template`, along with a tool called `update_form_field`. Those five names cover the pieces the founder is looking for: templates, form fields and agreements. The listing presents all of this as happening directly within Claude, and the plugin is added through its "Add to Claude" link.